# Lab exercise: upload a skill and attach it in one Python script

**Goal.** Use the Python SDK to create a custom skill, then build a Claude Managed Agents agent (beta, header `managed-agents-2026-04-01`) on `claude-opus-5-6` that has both this skill and Anthropic's Excel skill. A skill is a set of files that gives an agent domain expertise. The exercise uses the Skills API, which agents on Amazon Bedrock don't use because they get skills from folders.

**Setup.** Make a directory named `example_skill` that contains a `SKILL.md` file with a `name` field.

**Solution.**

```python
import anthropic
from anthropic.lib import files_from_dir

client = anthropic.Anthropic()

skill = client.skills.create(
    files=files_from_dir("example_skill"),
)
print(skill.id, skill.latest_version_id)

agent = client.beta.agents.create(
    name="Financial Analyst",
    model="claude-opus-5-6",
    system="You are a financial analysis agent.",
    skills=[
        {"type": "anthropic", "skill_id": "xlsx"},
        {"type": "custom", "skill_id": skill.id, "version": "latest"},
    ],
)
```

**Review questions.**

1. *Where does the Files API come in?* It doesn't. `client.skills.create` sends the bundle directly to the Skills API.
2. *What display name does the skill get?* The script passes no `display_name`, so the value of `name` in `SKILL.md` is used.
3. *A colleague wants a display name that another skill in the workspace already has. Is that allowed?* Yes. An explicit `display_name` has no uniqueness requirement within the workspace, and it can run to 255 characters. Java and PHP spell the field `displayName`, while C# and Go spell it `DisplayName`.
4. *What could replace `skill.id` in a later script?* The literal ID returned at creation, which looks like `skill_01AbCdEfGhIjKlMnOpQrStUv`.